`next.Container.OfContainers.ID` is where a follow-up Agent Skills request, here called `next`, records the container to reuse in the Anthropic Go SDK. The id joins the same `Skills` list that the first request sent and does not replace it. The assignment is guarded, because `response.Container.ID` is empty when the Messages API response has no container.

```go
next.Container = anthropic.MessageCreateParamsContainerUnion{
    OfContainers: &anthropic.ContainerParams{Skills: skills},
}
if response.Container.ID != "" {
    next.Container.OfContainers.ID = anthropic.String(response.Container.ID)
}
```